An e-learning team is wiring up a review job that needs an agent, a cloud environment, and a writable store of notes kept between runs. The developer has all three as files and isn't sure how to reference each one.

A deployment file for `ant apply` (`ant` CLI 1.30.0 or later) names all three by relative path, here in `deployments/review.md`:

```markdown
---
name: Course code review
agent: ../agents/reviewer.md
environment_id: ../environments/cloud.yaml
resources:
  - path: ../memory_stores/review-notes.yaml
    access: read_write
---

Review any open pull requests.
```

Each path is translated for the Claude API:

- `agent` is sent as `{type: agent, id, version}`.
- `environment_id` is sent as the environment's ID.
- The memory store is attached through an object under `resources`, where `path` points to its file and `access: read_write` is kept alongside it.